**Deleting a dead tool from our agent. Surely removing something can't touch the output schema's cache?**

*The agent runs on Claude Opus 4.5 with a JSON output schema plus five tools, and one tool is never called.*

It can. On Claude 5.5 and earlier models such as Claude Opus 4.5, the Claude API compiles structured outputs schemas into a grammar and caches it for 24 hours from last use. When a request uses structured outputs and tool use together, its set of tools matters to that cache along with the schema's structure. Going from five tools to four changes the set, so the cache is invalidated even though the output schema is untouched.

Expect added latency on the first request after the cleanup while the grammar compiles. Requests after that one benefit from the cache again.